# How Claude Code runs inside GitLab CI/CD

Claude Code for GitLab CI/CD is an integration that puts Claude to work in a project's pipelines. Each AI task runs in an isolated CI/CD job, and the results are committed back through merge requests (MRs). The integration is currently in beta, so its features and functionality may change.

Underneath, the integration rests on the Claude Code CLI and the Agent SDK. These two pieces make Claude usable programmatically, both in CI/CD jobs and in custom automation workflows.

## Event-driven orchestration

Work begins with an event. A team chooses its triggers and GitLab listens for them. One example is a comment that mentions `@claude`, which can appear in an issue, an MR or a review thread. Once a trigger fires, the job proceeds in three stages:

1. It collects context from the thread and from the repository.
2. It builds prompts from that input.
3. It runs Claude Code.

## What the job can accomplish

Within a GitLab pipeline, Claude Code handles five kinds of work:

- **Merge requests:** it creates and updates MRs from issue descriptions or comments.
- **Performance:** it analyzes performance regressions and proposes optimizations.
- **Features:** it implements a feature directly in a branch and then opens an MR.
- **Defects:** it fixes bugs and regressions that tests or comments have identified.
- **Iteration:** it responds to follow-up comments and revises the requested changes.

The last capability follows from the event model. Because a comment in a review thread can serve as a trigger, and because the job gathers context from that thread, a reviewer can ask for another round of changes in the place where the discussion is already happening.